After a busy holiday week, Owen, who turns wooden bowls for his Etsy shop, has lost track of his customers. He cannot remember who still needs a note about shipping and who never got thanked.

The buyer-follow-ups skill in the Review Replies for Etsy plugin, listed in the Claude marketplace, addresses this. Per the listing, it shows which Etsy buyers are due a message, such as a thank-you, a shipping note or a review request, and it supplies the text ready to send. The skill is meant for times when a seller wants to follow up on orders or thank buyers, which matches Owen's situation. With the plugin added to Claude, Owen can ask which of his buyers he should write to, and buyer-follow-ups gives him both the people who are due a message and the wording for each.